**We're moving our support bot to a newer Claude model. Can I keep the effort level that we picked last time? And if I retest, is comparing token counts on a toy prompt enough?**

Retest, and use better material than a toy prompt. Effort, the Claude API setting for how many tokens go into a response, is calibrated separately for each model. The recommended check is an effort sweep: send one prompt at every effort level, then compare the tokens and time that each level takes. Run one whenever you adopt a model or tune a route in your app.

Feed the sweep real requests from your support bot. Also read the answers themselves, because the counts tell you what a level spends and say nothing about what Claude wrote.